**Q: I'm new to this. What's the smallest amount of browser code that gets me into a Zoom Video SDK session with camera and sound on?**

The web quick start in the custom video guide of the partner-built Zoom plugin for Claude (Anthropic's knowledge-work-plugins repository) does it in a few calls:

```javascript
import ZoomVideo from '@zoom/videosdk';

const client = ZoomVideo.createClient();
await client.init('en-US', 'CDN');
await client.join(topic, signature, userName, password);

const stream = client.getMediaStream();
await stream.startVideo();
await stream.startAudio();
```

You import `ZoomVideo` from the `@zoom/videosdk` package and create a client. The client is initialized with `'en-US'` and `'CDN'`, then joins using a topic, signature, user name and password. After joining, `client.getMediaStream()` returns the stream object, and `startVideo()` and `startAudio()` on that stream turn on video and audio.